Mei maintains IAM policies for a game studio. Claude's AWS requests from Slack were failing, and CloudTrail listed `AccessDenied` for the role connected through Claude Tag's federated agent access.

That code sends her to the role's trust policy, where three things must hold:

* The condition keys begin with `identity.anthropic.com/agents:`.
* The `aud` (audience) condition uses `StringEquals` on `sts.amazonaws.com`.
* The `sub` (subject) condition matches the token's subject, through either `StringEquals` on this agent's full subject or `StringLike` on the pattern below.

```
wimse://identity.anthropic.com/org/<your organization ID>/agent/*
```

If Mei pins a full subject, she first checks that it starts with her organization's **Subject prefix**, `wimse://identity.anthropic.com/org/<your organization ID>/agent/`. She should also confirm that the role still exists under the same name, because deleting or renaming it produces `AccessDenied` too.